Readers who need detailed analysis, or who want a specific scenario examined, are referred elsewhere at the end of the sample financial forecast report in the Chief of Staff agent example from Anthropic's claude-cookbooks GitHub repository. After its financial health score for the fictional TechStart Inc, the report closes with a note stating that it was generated using current financial data and company metrics. The same note names who to consult for those two needs: the financial-analyst agent.